**Pull request description: enable manual extended thinking in the revenue agent**

**Summary.** The agent calls the Claude Messages API with Claude Sonnet 4.6 (`claude-sonnet-4-6`) and two client tools, `calculator` and `database_query`, which run in our own code. This change switches on manual extended thinking and adjusts `tool_choice`, the parameter that controls whether the model calls a tool.

**New request fragment**

```json
{
  "thinking": { "type": "enabled", "budget_tokens": 10000 },
  "tool_choice": { "type": "auto", "disable_parallel_tool_use": true }
}
```

**Why `any` was removed.** Of the four `tool_choice` types, `any` forces a call to one of the supplied tools and `tool` forces a call to a named one. Once thinking has type `enabled`, no Claude model allows a forced call, so changing models wouldn't help. The remaining types are `none`, which blocks tool calls, and `auto`, the default, which leaves the decision to the model. The agent needs its tools, so it uses `auto`, and the prompt now spells out when each tool should be used. Separately from thinking, `any` and `tool` produce a 400 error on models that refuse forced calls.

**Why the parallel flag was added.** Parallel tool use is on by default, so one response might hold several `tool_use` blocks, each a request to run a tool. We want one step per response. The `disable_parallel_tool_use` flag sits inside the `tool_choice` object, and with `auto` it caps each response at one call. A response with zero calls is still possible.

**Loop behavior for reviewers to confirm**

1. The handler pulls `name`, `id` and `input` out of the `tool_use` block.
2. It runs our function of that name.
3. The follow-up request appends an `assistant` message with the response's `content` unchanged, including `thinking` blocks, and then a `user` message with a `tool_result` for each `tool_use` block.